**Briefing: S&P - Deterministic Retrieval for Company and Financial Data**

**Subject.** S&P - Deterministic Retrieval is a Claude marketplace plugin for access to S&P Global data.

**Builder.** Kensho built the plugin. In the words of the marketplace listing, Kensho is "S&P Global's AI innovation engine".

**Tools named for company information.** A general entry, `get_info_from_identifiers`, is joined by three tools whose names begin with `get_company_`: `get_company_summary_from_identifiers`, `get_company_description_from_identifiers` and `get_company_other_names_from_identifiers`. Two more have names that point outward from a company to others, namely `get_competitors_from_identifiers` and `get_business_relationship_from_identifiers`.

**Tools named for financial and market data.** Statements and line items each have a tool, `get_financial_statement_from_identifiers` and `get_financial_line_item_from_identifiers`. Segments appear in `get_segments_from_identifiers`. Prices and capitalization are the subjects named in `get_prices_from_identifiers` and `get_capitalization_from_identifiers`.

**Common feature.** The six company tools and five financial and market tools above all begin with `get_` and end in `_from_identifiers`.

**Related product.** S&P Global - Adaptive Retrieval can run alongside S&P - Deterministic Retrieval. The pairing is intended for teams that need structured data access and flexible data access together. The two names differ slightly in form: the deterministic plugin is titled "S&P - Deterministic Retrieval", while the adaptive one is written "S&P Global - Adaptive Retrieval".